**`addChart()` and native charts in the `pptx` skill**

`addChart()` is the `pptxgenjs` method that Anthropic's `pptx` skill (anthropics/skills on GitHub) tells Claude to use for everything PowerPoint can chart. Combo charts pass an array of `{type, data, options}` entries. Some PowerPoint-native features, such as trendlines and error bars, aren't exposed by the library; for those the skill says to compute the extra series or post-process the generated OOXML, and not to fall back to a rendered image. Only chart types with no native PowerPoint form (Sankey, network, chord) go in as images.